**We take payments through both PayPal and Braintree. Which part of Windsor.ai for Finance handles comparisons and trends across services?**

That is the finance-insights skill. Within the Windsor.ai for Finance plugin for Claude, finance-insights reports, ranks, compares and trends finance performance across Stripe, QuickBooks, PayPal, Xero, Chargebee and Braintree, working through Windsor.ai. It is meant to be used when the user asks about topics such as revenue, charges and refunds. A question about how refunds are trending in PayPal and Braintree falls within that description. Making changes in Stripe or QuickBooks Online is the job described for a different skill, finance-manage.